A bakery owner named Helen has just had a new tool linked into her campaign workflow. She likes approving each step herself and asks whether this newcomer, which wasn't among the tools the workflow originally named, might act under looser rules.

Helen's workflow is canva-creator, a skill in Anthropic's Small Business plugin that builds a calendar, Canva social designs, captions, email copy and staged HubSpot posts, with owner approval required at every step. Her tool was connected through `build-connector`, the skill Claude offers when an owner wants something that isn't connected or listed. Once that connection exists, canva-creator treats the tool like any other optional connector, "under the same approval gates." Those gates are the skill's standing rules: for example, the calendar must be approved before any design is generated, and HubSpot posts are staged as `SCHEDULED` so the owner controls go-live. Helen's added tool gets no exemption.